**Swapping an MCP tunnel certificate with no proxy restart**

You don't need to restart the proxy of a Claude Enterprise MCP tunnel for it to load a new server certificate. Have your certificate authority issue a fresh `tls.crt` and `tls.key` that satisfy the server certificate requirements, and stop if the pair fails its check. Otherwise put both files on every install and verify that the proxy loaded them. This procedure is server certificate renewal, used before expiry and whenever the certificate needs another hostname.